Federation issuers, which are created in the Claude Console for Workload Identity Federation (WIF), are registered per trust domain when workloads get their identity from Idira Secure Workload Access (SWA), the SPIFFE implementation in Idira's Secrets Manager. Every SWA trust domain carries a distinct issuer URL and a distinct set of signing keys. An organization whose workloads call the Claude API from two trust domains therefore creates two federation issuers, each holding the URL of its own domain.